An issuer's `check_jti` field controls the single-use check in Workload Identity Federation on Claude Platform, the feature that exchanges an identity provider's JWT for an Anthropic access token. The field is enabled by default. While it is on, a JWT carrying a `jti` claim can be exchanged only once for each issuer, and Anthropic rejects a second exchange with the same `jti` as a replay. JWTs that have no `jti` claim are not subject to the check.